Contract Assignment is Mode 2 of integration-management, a post-closing M&A integration tracker skill in the corporate-legal plugin of Anthropic's claude-for-legal repository. It is the skill's dedicated initialization for contract assignment work and is invoked like this:

```
/corporate-legal:integration-management --contracts [--deal [code]]
```

The mode is kept apart from the main `--init` run, which builds the phased workplan and consent tracker. That separation lets a legal team run it independently and run it again whenever the list of contracts changes.